A nonprofit's grants writer leaves on Friday, and the program director wants to know whether the team will still be able to open the projects she built in Claude. One colleague says everything vanishes, while another insists everything stays.

Neither is right as a general rule. In a Claude Team or Enterprise organization, access to a removed user's projects depends on the visibility settings of each project. A project set to private can't be opened by the remaining members. One shared with the entire organization shows up under the "Team" tab, where members view or edit it according to their permissions. One shared only with specific people appears under "Shared with me" for those people.

The director asks the writer to go through her projects before she leaves and check how each one is shared.